An indie game developer, Henrik, handed Claude a save-file bug before going out to walk the dog. Now he has two worries: how he will know it is finished, and where in his repository the changes will end up.

When Claude completes a task in a Claude Code cloud session, a session running on cloud infrastructure, it pushes the changes to a new branch in his GitHub repository, and Henrik receives a notification. He can review the changes and then create a pull request, GitHub's proposal to merge a branch, directly from the interface. That pull request includes all of Claude's work on the save-file bug. It is ready for his review and for any additional changes he wants to make.